A chat window built in C# may need to react to every event of a Claude API stream and, when the reply is done, keep the complete `Message` with its content, tool inputs, stop reason and usage. Reading the stream twice would send two requests. The C# SDK covers both needs in one pass on `client.Messages`: the events are collected during the loop, and the result is read afterward from a `MessageContentAggregator`.

```csharp
var aggregator = new MessageContentAggregator();
await foreach (RawMessageStreamEvent evt in client.Messages.CreateStreaming(parameters).CollectAsync(aggregator))
{
    // update the window from evt
}
Message message = aggregator.Message();
```